Shoppers at a specialty coffee roaster finish choosing beans in chat and then type "okay, buy it." The developer is unsure what should happen next, especially as payment takes place on a page that another company hosts.

Claude for commerce, an open-source reference blueprint for commerce agents on Claude, handles this step in its shopping agent. Checkout stages a summary, and the customer confirms that summary in your app. The backend interface that the agent uses has no method for placing an order or moving money.

For a hosted checkout such as the roaster's, your back end returns the checkout URL and the host renders it. The URL is not passed through the model on the way. The developer's job is to have the back end return the link when the agent hands off the filled cart.